# Decision Guide: Acting on One Workspace Member with the Claude API

This guide helps you pick an endpoint in the Claude API's beta organization reference when you already have a particular workspace member in mind.

**First question: is the target one specific member?** The reference provides five Workspace Members endpoints, namely List, Create, Get, Update and Delete, all under `/v1/organizations/workspaces/{workspace_id}/members`. Three of the five (Get, Update and Delete) extend that path with `/{user_id}`. If you are working with one member, those three are the candidates, and you need two values to fill in the path: the workspace ID for `{workspace_id}` and the user ID for `{user_id}`.

**Second question: what should happen to that member?**

To retrieve the member, call Get Workspace Member. It uses GET, and the workspace ID and user ID together identify who is meant.

```
GET /v1/organizations/workspaces/{workspace_id}/members/{user_id}
```

For a change to the member, call Update Workspace Member. The method for this endpoint is POST.

```
POST /v1/organizations/workspaces/{workspace_id}/members/{user_id}
```

When the member should be deleted, the endpoint is Delete Workspace Member, which uses the DELETE method.

```
DELETE /v1/organizations/workspaces/{workspace_id}/members/{user_id}
```

**Final check: does the method match the intent?** The path is the same in all three requests, character for character. Code that builds this path once can reuse it for getting, updating and deleting, and the choice among GET, POST and DELETE selects which of the three endpoints receives the request.